**Someone mentioned "control plane" and "data plane" in our Claude Managed Agents design meeting. What do those terms cover, and which one is my application responsible for?**

They describe the recommended division of labor between the `ant` CLI and your code.

The control plane is the creating and updating of agents and environments. The CLI owns it: you keep those definitions in version-controlled files and sync them with `ant apply`.

The data plane is the running of sessions, and that part is yours. Your TypeScript application holds the stored agent ID and passes it to `client.beta.sessions.create` whenever there is work to do.

Under this split, request-handling code has no reason to call `client.beta.agents.create`. When programmatic provisioning can't be avoided, that call still belongs in setup and stays out of the request path.